The `tools` parameter of a Claude API request lists the custom tools that Claude Fable 5.1 can call. Each definition has a `name`, a `description` and an `input_schema`, which lays out the arguments. This Python definition declares a `read_file` tool that takes one required string, `path`:

```python
tools = [
    {
        "name": "read_file",
        "description": "Read a UTF-8 text file from the working directory.",
        "input_schema": {
            "type": "object",
            "properties": {"path": {"type": "string"}},
            "required": ["path"],
        },
    }
]
```